**Q: My Claude Code plugin ships a little Node server that exposes database tools. Where do I register it so Claude can call them?**

That is an MCP server, which gives Claude tools from an external system. Declare it in a file named `.mcp.json` at the plugin root, under the `mcpServers` key:

```json
{
  "mcpServers": {
    "db": {
      "command": "node",
      "args": ["${CLAUDE_PLUGIN_ROOT}/server.js"]
    }
  }
}
```

This entry starts a local server from `server.js`, a script stored inside the plugin. If the plugin is called `my-plugin`, the server shows up in `/mcp` as `plugin:my-plugin:db`. Run `/reload-plugins` in an open session, or start a new session, so Claude Code picks it up.